**A dropped connection or unusable answer while listing saved sessions**

The list of saved sessions that `/resume` opens in a Claude Desktop SSH remote session needs a working connection and a usable answer from the host. When either is lacking, have the user select **Try again** before investigating. A repeat failure calls for reading the log and, where a launcher is in use, verifying that its answers are correct and arrive in time. This failure is worded `Couldn't load sessions from the host.`